**My company has no rules on disclosing AI use. I figured I'd hold off until someone writes a policy. Sensible?**

The lack of a policy is actually a good reason to begin now. Start writing AI diligence statements, which acknowledge AI's role in your work and commit you to responsibility for the final output. Doing so establishes a personal standard of transparency, and your practice can inform the organizational policy when it arrives. Share your approach with your manager or team as well. Early adopters often end up shaping the norms that their organization follows.